Shoppers at an online furniture store sometimes ask Claude to browse the catalog for them, and the store's developer wants those page loads to pass the site's traffic filter. The first idea is to paste a fixed set of Anthropic address ranges into the filter once and leave it there.

Claude's hosted browser has its own list. It uses the IP addresses published under `Claude-Agent` at this location:

```text
https://claude.com/.well-known/sail
```

The store's filter should take its addresses from that `Claude-Agent` entry. They can change over time, so a copy made once can go out of date and needs checking against the published list again. Anthropic's support site also has an article on how Anthropic-hosted browsers identify themselves when they browse the web on a user's behalf.